**Which Kubernetes object decides how and where the sandbox pods of self-hosted Claude Managed Agents run? I need to switch ours to plain containers.**

A RuntimeClass does both jobs: it selects the runtime for sandbox pods and the nodes they are placed on. Plain containers means `runc`, the standard container runtime, and using it takes two pieces of configuration. You create a RuntimeClass with `handler: runc` and a `scheduling` block aimed at your sandbox nodes, and you name that class in the sandbox values file, `cma-values.yaml`:

```yaml
runtimeClass:
  name: runc
  create: false
```

Make this switch only if your nodes can run neither gVisor nor Kata, which Anthropic recommends. Under `runc`, agents' commands share the node's kernel.